**Build variance**

Build variance is the run-to-run variation in a generated artifact that an eval runner produces before scoring a Claude-powered app. Reps, the repeated runs of each prompt, reduce only the noise that they re-sample. If the runner builds the artifact once and reuses it for every rep, the build step is never re-sampled. Its variance then stays exactly as large as before, regardless of the rep count.